The Deepgram README in the Claude Cookbooks (anthropics/claude-cookbooks) lists favorite resources for getting started with Deepgram. Apart from the SDKs, it names four. The API Playground is at playground.deepgram.com, the Starter Apps are in the deepgram-starters GitHub organization, the documentation is at developers.deepgram.com, and the blog posts are at deepgram.com/learn.